Firewall rules are part of preparing to run the Claude Desktop app against your own inference provider. A set of required hosts has to be allowed in the deployment. A second set, the sign-in and configuration hosts of the Enterprise Admin Console, has to be allowed as well when that console is your planned way to deliver configuration to devices. This is the network access step in setting up Claude Desktop on third-party (3P).